**Q: I run an HTTP front end that starts a stdio MCP subprocess for each session. What does sessionless MCP tell me to key on instead?**

It doesn't prescribe anything. SEP-2567 (created 2026-03-11), which removes sessions and the `Mcp-Session-Id` header from the Model Context Protocol, calls your setup the residual gateway case. Gateways with stateless upstreams can drop sticky routing, but one that bridges HTTP to stdio with a subprocess per session still has to match requests to subprocesses, so it needs a different correlation key.

The SEP suggests routing by the authenticated principal, by a cookie, or by a header that the gateway issues. It treats the choice as a transport-layer concern and does not define it, so expect a designed replacement rather than a mechanical edit.